The next-steps decision tree closes the output of the internal-investigation skill in Anthropic's employment-legal plugin (claude-for-legal repository), following `## Outputs` in the plugin's CLAUDE.md. The skill tells Claude to customize the options to what was just produced. Five default branches serve as a starting point and are not fixed: draft the X, escalate, get more facts, watch and wait, and something else. The lawyer picks the branch.